Some of your customers may build on your product and serve Claude onward to buyers of their own. Those buyers are one step too far removed: you can't be the route through which they obtain Enterprise Frontier Safeguards (EFS), the beta feature that keeps safety data in a bucket held by you or your customer. If a software vendor is your customer, for example, the businesses that the vendor serves with Claude are outside what you can offer.